Every Friday, Devon, an account manager, copies records out of Salesforce, pastes them into Claude, and then retypes the same long explanation of how his team formats a renewal brief. He has two separate problems, and Claude has a building block for each.

The copying is solved by a connector. Connectors make an organization's data accessible to Claude by giving it access to the tools that teams already work in, such as Google Drive, Slack, Salesforce and GitHub. With Salesforce connected, Claude can reach the records itself.

The retyping is solved by a skill. A skill is a set of instructions telling Claude how to carry out a particular task, and it can cover a simple job or a multi-step workflow. Devon's explanation of the renewal brief becomes a skill, so the connector supplies the data and the skill supplies the method.